**403 when setting session metadata as a `user`**

*My login to our self-hosted Claude Managed Agents server works, but setting one particular metadata key fails with `403`. A colleague sets it without trouble. I thought our roles were equivalent.*

Your colleague probably has `developer`. The `developer` and `user` roles have the same access to resources, but they differ when the server forwards session metadata to other services in request headers or agent tokens. A `developer` can set those forwarded keys to any value, and a `user` who sets one gets a `403` error.

The receiving services might rely on those values. For that reason, administrators should grant `developer` only to people they trust to choose them, and `user` to everyone else.